A setup script that creates an agent for Claude Managed Agents (beta) should write down two things before it exits. One lets every later session, or run, find the saved configuration. The other records which immutable version was created, which matters because a session given only the ID string uses the latest version. Both come back from `POST /v1/agents`, as `agent.id` and `agent.version`.